# Worked example: following a long Claude Code task from your phone

Dana runs Claude Code 2.1.326 (released November 16, 2026) and wants to leave her desk while Claude works through a long task. She starts a Remote Control session, which she can read on her phone or in a browser:

```
claude remote-control
```

**Reading replies.** The text arrives on her phone while Claude is still writing it. Streaming was added in 2.1.326 for replies from `claude remote-control` sessions, and also for Claude Desktop and VS Code sessions.

**A permission question.** Partway through, Claude wants to run a Bash command, and the command asks first. That release tightened Bash permission checks so that some commands ask, or are refused where no one can answer. It tightened Code Mode's checks as well, so that more sandboxed commands ask or are refused.

**A slow browser step.** Claude in Chrome then makes a long `browser_batch` call that needs two minutes. Under the earlier limit of 90 seconds, its finished result could have been lost. Version 2.1.326 raised the time allowed to 150 seconds, and 120 seconds fits inside that.

**Is a session finished?** Dana also has a terminal session waiting on a background command. Claude Code sends status reports through the Program Status Protocol (OSC 7501). The release changed those reports to list background commands, monitors and MCP tasks, and to show a session that is waiting on them as working. Previously it showed as done.